For a weekend project, a beekeeper who codes in Python wants a hive-log companion she can talk to all season in a single thread. She needs the smallest working example that keeps the history from outgrowing the context window.

Threshold compaction, a beta feature of the Claude Messages API, summarizes older context automatically, starting at 150,000 input tokens by default. The basic pattern on Claude Opus 5.6 is one request and one append:

```python
client = anthropic.Anthropic()

messages = [{"role": "user", "content": "Help me plan my spring hive inspections"}]

response = client.beta.messages.create(
    betas=["compact-2026-01-12"],
    model="claude-opus-5-6",
    max_tokens=16000,
    messages=messages,
    context_management={"edits": [{"type": "compact_20260112"}]},
)

messages.append({"role": "assistant", "content": response.content})
```

The final line stores the complete content, so any `compaction` block, which holds the summary, stays in the history. The 16,000 limit is there because it also caps the summary, and Claude Opus 5.6 writes long ones.